`output_config.effort`, the Messages API setting for how many tokens Claude spends on a response, is the only form of effort listed on Claude Models on Google Cloud (Google managed) and on Microsoft Foundry (hosted on Anthropic). Both platforms support Claude Fable 5.2, Claude Mythos 5.2, Claude Fable 5.1, Claude Mythos 5.1, Claude Fable 5, Claude Mythos 5, Claude Opus 5.6, Claude Opus 5.5, Claude Opus 5, Claude Opus 4.8, Claude Opus 4.7, Claude Opus 4.6, Claude Opus 4.5, Claude Sonnet 5.6, Claude Sonnet 5.5, Claude Sonnet 5, Claude Sonnet 4.6 and Claude Haiku 5.5.